**Code transcripts that outlast a 3P reset**

After a device's Claude Desktop on third-party (3P) state is reset, transcripts of its Code sessions are still on disk unless someone deletes them separately. Clearing them has a side effect, because their folder is also used by standard Claude Desktop and by Claude Code in the terminal, whose transcripts would disappear too. That shared folder is `~/.claude/projects/`.